An analyst at a retail chain complains to Grace, the platform owner, that some Claude requests were blocked this morning. Grace also suspects others slipped past the company's screening endpoint when it was slow to answer.

Both outcomes show up in the Claude Compliance API as per-request Inference hooks activities. `inference_hooks_request_denied` means inspection denied the request and it was blocked. `inference_hooks_request_failed_open` means the request went ahead without inspection, because no verdict could be obtained and the organization's Inference hooks configuration is set to fail open.

```http
GET /v1/compliance/activities?activity_types[]=inference_hooks_request_denied&activity_types[]=inference_hooks_request_failed_open
```

One gap to remember: while the Inference hooks circuit breaker is tripped, no per-request Inference hooks activities are recorded, so Grace should also look for `inference_hooks_circuit_breaker_tripped`.